A codebase map, in Anthropic's guidance for Claude Code, is a lightweight markdown file at the repo root that lists each top-level folder with a one-line description of what lives there. It serves as a table of contents that Claude can scan before opening files, and it is meant for organizations whose code isn't consolidated in a conventional directory structure. With hundreds of top-level folders, the root file should describe only the highest-level structure, and subdirectory CLAUDE.md files add detail, loading on demand. In simpler cases, @-mentioning specific files or directories can do the same job.